`anthropic-ratelimit-*` is the naming pattern for the rate limit headers on Claude API HTTP responses. The asterisk stands for the rest of each header's name, and `anthropic-ratelimit-requests-remaining` is one example. In the Claude C# SDK, these headers are read from the HTTP response that a call made through `client.WithRawResponse` returns, shown here as `response`.

```csharp
response.TryGetHeaderValues("anthropic-ratelimit-requests-remaining", out var values)
```